**A cost breakdown by thread that won't reconcile**

Suppose a report lists what each thread of a Claude Managed Agents (beta) session cost, and the column total differs from the session's cost. The gap is expected. Per-thread numbers, taken from `list_cost` in each thread's `usage` (alongside `active_seconds`), are rounded one by one and contain none of the session's running-time charge. The spend cap ignores that column total. Budget enforcement uses the session-wide cost at public list rates, reported as the session's `usage.list_cost`.